The AllTrails plugin is a listing in the Claude marketplace that carries the tagline "Find your next hike." It brings AllTrails, an outdoor exploration platform, into Claude. The listing describes the plugin's purpose in one line: "Find your next outdoor adventure with AllTrails, directly in Claude." Its page is at claude.com/marketplace/plugins/alltrails and includes an "Add to Claude" link.